Sometimes a member of a Claude organization wants to pass a skill or plugin to a few chosen colleagues and not put it in the directory. Publishing isn't required for that, and the organization's Publishing setting is a different control that covers only publishing to the directory. The feature for handing skills and plugins to specific people is called Skill sharing.